# Delegation and control in the Claude Small Business plugin

The Small Business plugin lets Claude work in a company's accounting, payments, CRM and other tools through skills, which are instructions for specific tasks. It requires a Pro, Max, Ultra, Team or Enterprise plan. Several rules define how far Claude's role extends.

**Approval.** Skills draft, propose and stage. A message is not sent, a post is not published and a bill is not paid until the user says so.

**Access.** Claude reads what the user's own account in each connected tool can read, and nothing beyond it. Permissions already set in those tools continue to apply, so an employee who cannot see something in QuickBooks today cannot see it through Claude either.

**Training.** Anthropic does not train Claude on the business's data. The full policy is in Anthropic's Trust Center.

**Judgment.** Claude prepares the work and shows what it found. Deciding what to charge, what to sign and what to send the accountant belongs to the owner and their professionals.

The user's part in the approval step is to compare the staged result with something already known. For a batch of overdue-invoice reminders, that means picking a familiar customer and confirming that the draft reminder agrees with the books, then scanning the list for entries that do not belong. If an invoice known to be settled appears as open, the user should stop and resolve the mismatch before anything goes out. The same habit applies to every skill in the plugin.